Out of habit, Luis begins every application package for his school district with a list of dependencies: which runtime goes first, which framework must already be present. He opens a blank list for Claude Desktop, which the district is deploying to Windows devices for Claude for Government.

The list can stay empty. The Claude Desktop `.msix` package is self-contained, so no separate runtime or framework has to be installed ahead of it. Luis should keep this distinct from what individual features need. Git for Windows, for example, is required for Code sessions that use a Git worktree and for hooks written for Bash, and for every Code session on Claude Desktop versions earlier than 2.9939.2. Cowork, the app's agentic workspace, needs a device that can start its virtual machine.